**Why does so much of our Claude spend show no Project?**

*We're on Claude Enterprise. In the cost report a big chunk has `claude_project_id: null`. Is that all usage outside Projects?*

Usage outside a claude.ai Project is only one of the causes. In the Claude API's beta Get Cost By Dimension endpoint (`GET /v1/organizations/analytics/cost`), `claude_project_id` is null on every row unless it is in `group_by[]`. Once you group by it, it is still null for:

- usage outside a Project,
- products that do not record a Project,
- most usage from before Project IDs were captured,
- some usage that had no Project assigned when it ran.

A null row therefore mixes several kinds of spend. The dimension is limited to Claude Enterprise organizations.